For documentation there is context7, and for frontend work there is Playwright; both are examples of external integrations. The Plan agent and frontend-design are examples of packaged expertise. The first pair illustrates the MCP Servers category and the second pair illustrates the Skills category in Claude Code Setup, the plugin in anthropics/claude-plugins-official that scans a codebase and recommends Claude Code automations suited to it.